**Did someone download a member's personal plugin files?**

That question is the only one about plugin or connector reads that Claude Enterprise's Activity Feed can help answer. Who listed connectors or viewed connector requests can't be learned there, because the beta Connectors API logs no reads. Other Plugins API reads go unrecorded as well. The exception is a download of a plugin's files from a member's personal marketplace, which the Compliance API's feed can record under the name `claude_plugin_archive_accessed`.